**On my Windows laptop Claude Code runs everything through Git Bash, while a coworker gets the PowerShell tool. Same kind of account. What differs?**

Check whether your sessions fetch feature flags, the switches Claude Code gets from Anthropic to enable some features. For claude.ai and Console accounts on Windows with Git Bash installed, getting the PowerShell tool by default depends on that fetch. When it's off, for instance through `DO_NOT_TRACK`, shell commands go to Git Bash. Setting `CLAUDE_CODE_USE_POWERSHELL_TOOL=1` overrides that:

```powershell
$env:CLAUDE_CODE_USE_POWERSHELL_TOOL = "1"
claude
```

Your coworker may have fetching on, or may not have Git Bash at all. On Windows without Git Bash, the PowerShell tool stays on even with fetching off.